`toolSearchEnabled` is the key that controls MCP tool search, the on-demand loading of MCP tool schemas, in Claude Desktop on 3P (third-party deployments). On most LLM gateway deployments its effect depends on the app version. In Claude Desktop 18.57950.1 or later, tool search is on unless the key is set to `false`. In earlier versions, tool search stays off unless the key is set to `true`.